Creating a meeting note, producing a summary or changing existing note content through Claude draws on a group of six tools. On the creation side are `create_meeting_note_from_transcript`, `generate_summary` and `list_templates`. On the editing side are `update_private_notes`, `update_meeting_title` and `update_summary`. The Claude Marketplace listing names all six among the tools of the Granola plugin, which brings Granola's AI notepad for meetings into Claude.